**SDK tool runner versus manual tool handling (Claude API)**

The tool runner is the part of Anthropic's SDK that executes tools and sends their results to Claude for you. It takes over a job that otherwise falls to your application: reading each `tool_use` block (Claude's request to call a tool) in a response, running that tool, and replying with `tool_result` blocks that report the output or the error. Teams that need custom control over how tools execute write this handling themselves. In other cases, the tool runner is the recommended route.